**Code review: a server that elicits input during a task (MCP SEP-1686)**

The server under review implements SEP-1686, the Model Context Protocol (MCP) Tasks proposal created on 2025-10-20, which is a historical record of the experimental tasks feature in the `2025-11-25` specification. It acts as the receiver, the party executing a task-augmented tool call, and sends two elicitation requests mid-run. Part of its transition table, in plain TypeScript, reads:

```typescript
const next = {
  working: ["input_required", "completed", "failed", "cancelled", "unknown"],
  input_required: ["submitted", "working", "completed", "failed", "unknown"],
};
```

**Remove `submitted`.** The `working` row is right: `input_required` or a terminal status. From `input_required`, the valid targets are `working` or a terminal status, and neither status may go back to `submitted`.

**Add `cancelled` to `input_required`.** Requestors MAY send `notifications/cancelled` at any point in execution, including while input is awaited. After such a cancellation, the server SHOULD disregard pending responses to the elicitations.

**Set the status when sending.** The handler leaves the task in `working` while it elicits. Sending a task-associated request, whether elicitation or sampling, MUST move the task to `input_required`.

**Tag the elicitations.** They go out without metadata. Every request, notification and response related to a task MUST carry this in `_meta`, and an elicitation that the tool call depends on MUST use the tool call's task ID:

```json
"_meta": {
  "modelcontextprotocol.io/related-task": {
    "taskId": "786512e2-9e0d-44bd-8f29-789f320fe840"
  }
}
```

**Wait for both answers.** The handler resumes after the first reply. The task SHOULD remain in `input_required` while related requests are pending, and MAY leave it, typically for `working`, once all required responses are in.